An executive assistant asks Claude to put a staff briefing on the director's team calendar day, using her own Outlook calendar. The tool that Claude calls comes back with a permission error, so she creates the event by hand and reports it to IT.

In the Microsoft 365 connector for Claude Desktop (Claude for Government), a tool's permission error means that the Microsoft Graph permission the tool needs is not approved on the Microsoft Entra app registration. Creating calendar events, for instance, uses `Calendars.ReadWrite`.

The administrator works in this order:

1. Add the permission under the app registration's **API permissions**.
2. Select **Grant admin consent** again.
3. Select the permission under **Access** on the **Microsoft 365** card on the Config page.